Halfway through a wardrobe build, a shopper asks a furniture-assembly helper where the cam locks go. The backend had told the API to stop after condensing the chat, so it now holds a summary and no answer.

A second call produces the answer. After a paused threshold compaction (a Messages API beta that summarizes older context at a token trigger), Anthropic's Python example keeps both the beta header and the edit, and leaves out `pause_after_compaction`:

```python
response = client.beta.messages.create(
    betas=["compact-2026-01-12"],
    model="claude-opus-5-6",
    max_tokens=16000,
    messages=messages,
    context_management={"edits": [{"type": "compact_20260112"}]},
)
messages.append({"role": "assistant", "content": response.content})
```

Here `messages` is the `compaction` block followed by the preserved turns, or the full history if no summary was written. The edit has to stay, because a request containing a `compaction` block without it returns a 400 error. The content of this second response is what gets stored as the assistant's final message.